What must a first working build on the Zoom Video SDK contain? A Video SDK JSON Web Token (JWT) is one requirement, a call to `client.join(topic, ...)` is another, and the media stream lifecycle is the third. The Video SDK 5-Minute Preflight Runbook sets these three as its requirement for a Video SDK MVP, meaning a minimum viable product. Anthropic's `knowledge-work-plugins` repository holds that runbook within its partner-built Zoom plugin.